**Which Zoom SDK DLL does which job**

Background blur and similar AI features in the Zoom Meeting SDK for Windows are served by two Intel DNN libraries, `clDNN64.dll` and `mkldnn.dll`. For FFmpeg decoding, the relevant files are `avcodec_zm-59.dll`, `avutil_zm-57.dll` and `swscale_zm-6.dll`. The grouping comes from the Custom UI architecture notes of the partner-built Zoom plugin in the anthropics/knowledge-work-plugins repository, which assign the remaining job, core video rendering, to `zVideoUI.dll`, `zVideoApp.dll` and `zVideoAppFrame.dll`.